Marta writes scheduling software for a print shop. When an AI assistant starts a job through her server, the server returns a label such as `customer42-job7`. It is easy to read while debugging, but anyone who sees it can work out that `customer42-job8` is worth trying.

That label is a state handle in Model Context Protocol (MCP) terms: a string that a creation tool returns and that later tool calls pass back as an argument, because MCP has no protocol-level session. The non-normative tool-design guidance in specification version 2026-07-28 asks servers to consider opacity. Handles that encode internal structure invite parsing or guessing, while opaque identifiers do not.

Marta replaces the readable label with an identifier that reveals nothing about the customer or the job number. Her server keeps the job's details stored under that identifier and looks them up whenever a tool call presents it.